The CreateAgent object in Claude Managed Agents (beta, header `anthropic-beta: managed-agents-2026-04-01`) defines an agent, and creating one comes before anything else. Its request body puts `model`, `system`, `tools`, `mcp_servers` and `skills` at the top level, next to `name`, `description`, `multiagent` and `metadata`. Python and TypeScript send it with `client.beta.agents.create`, and Go uses `client.Beta.Agents.New`.

```json
{
  "name": "release-notes-writer",
  "model": "claude-opus-5-6",
  "system": "Draft release notes from merged changes.",
  "skills": [{ "type": "anthropic", "skill_id": "xlsx" }]
}
```